**Q: I assume Postiz uploads are limited to images and video, and the stats are just overall numbers per network. Correct?**

Both assumptions are too narrow. For media, the Postiz plugin for Claude Code supports uploads of four kinds: images, videos, audio and documents. For analytics, it tracks engagement at two levels: the platform level, which is the overall view you expected, and the level of the individual post. The plugin's claude.com marketplace listing offers sample prompts for each feature. "Upload this image and create a post with it on Instagram" uses media upload, while "Show me analytics for my recent posts" asks for performance data.